**Prompt caching, token counting and batch processing alongside Claude citations**

Prompt caching, token counting and batch processing are three Claude API features that work with citations, the feature that returns the document passages supporting each claim. Documents with `citations.enabled` set to true can be used with any of the three. For prompt caching, the source documents are what gets cached, and the generated citation blocks cannot be cached directly. Structured outputs is an exception to this compatibility, because combining it with citations returns a 400 error.